**What kind of provider data is behind Claude's NPI Registry connector, and who supplies it?**

The data includes self-reported information from enrollment records in NPPES, the National Plan and Provider Enumeration System run by the Centers for Medicare & Medicaid Services (CMS). Claude's NPI Registry connector can access legal business names, practice locations, NUCC healthcare provider taxonomy classifications, state licensing information, mailing addresses and optional health information exchange endpoints. Because providers report this information themselves, the licensing details need care. CMS warns that issuing a National Provider Identifier (NPI) does not validate that a provider is licensed or credentialed, so check with the state licensing board to confirm an active license.